**Anthropic.Aws 0.3.0: authentication features**

Anthropic.Aws 0.3.0, a release of the AWS package in the Anthropic C# SDK, came out on 2026-05-05 and added three authentication features to the client: Workload Identity Federation, interactive OAuth, and auth profiles. All three arrived together as a single client feature. The release came after version 0.2.0 of 2026-04-01 and before version 0.4.0 of 2026-05-11, which added the AWS client for Claude Platform on AWS.